**Enterprise Admin API keys outlive their creator's access**

An Enterprise Admin API key is the organization's property and is not tied to the user who made it. When created in claude.ai, it has no expiry. Three changes to the creator leave the key untouched: removal from the Claude Enterprise organization, deprovisioning through the identity provider, and a role downgrade. Removal and deprovisioning end the person's own access only. In all three cases, every key that they created stays active with the scopes it was originally given.